**Decision guide: do project tags fit your need?**

Project tags (beta) are labels such as `cost_code` = `CC-4410` that an organization places on claude.ai projects so that reports can group usage and cost. Several nearby needs are served by other APIs, so start with two questions.

*What kind of organization do you have?* Project tags are for Claude Enterprise organizations. If yours is a Claude Console organization, break cost down by workspace with the Usage and Cost Analytics API instead.

*What are you trying to accomplish?* In a Claude Enterprise organization, project tags are the right choice in these cases:

- You must charge Claude spend back to a cost center, a client-matter number, or some other code.
- You want a single total that covers a group of projects.
- Your codes live in another system and claude.ai should match that system.
- There are too many projects to tag by hand in claude.ai.

The last two cases are where the Admin API helps, since it lets your own systems set the tags.

Two other goals lead elsewhere:

- To set a spend limit on each member, use the Spend Limits API. Project tags classify spend for reporting, and per-member limits are a different job.
- To change Claude's settings in Slack, use the Claude Tag API. Its name contains the word "tag", but those Slack settings aren't related to project tags.